# Code review: a first draft of a room booking MCP tool

The draft below belongs to a local MCP server written with version 2 of the MCP Python SDK. The server starts with `mcp.run()`, so it communicates over stdio (standard input and output) with an app such as Claude Code. The booking API behind it is fictional.

```python
@mcp.tool()
async def find_and_book(day: date, hour: int) -> dict[str, Any]:
    """Find an available room and book it if asked."""
    print("Searching rooms")
    ...
```

**Comment 1: split this tool.** It both reads data and changes data. In chat, Claude in Manual mode asks for confirmation before using a tool, and a person can choose to always allow one. Staff will want to do that for searches so they don't have to confirm each one. With this combined tool, that choice would let bookings through too. Please write `find_available_rooms` for the search and `book_room` for the booking. A person can then always allow the first and keep confirming every use of the second.

**Comment 2: remove the `print()` call.** It writes to standard output, and a stdio server may put only MCP messages there. You usually won't see the text either, since that output goes to Claude Code instead of your terminal.

**Comment 3: log with the `logging` module.** Each line is written right away to standard error. That output is separate, and apps can show it as the server's log. Suggested change:

```python
import logging

logger = logging.getLogger(__name__)

# Inside the tool:
logger.info("Searching rooms")
```